An import of `com.anthropic.models.messages.*` alone leaves the Batch API types unresolved in a Java project built on the Claude API SDK, since those types are kept in a subpackage. Parameters for creating a batch (`BatchCreateParams`), the batch itself (`MessageBatch`), parameters for results (`BatchResultsParams`) and an individual response (`MessageBatchIndividualResponse`) all resolve from `com.anthropic.models.messages.batches`.

```java
import com.anthropic.models.messages.batches.*;
```